# Troubleshooting Claude Code: an approved command fails with `Read-only file system` or `Operation not permitted`

**Symptom.** Bash sandboxing, which runs Claude's shell commands under operating system limits, is on. You started Claude Code in `~/my-app` and approved this command:

```bash
touch ~/notes.txt
```

It fails with `Read-only file system` on Linux and WSL2, or with `Operation not permitted` on macOS. Meanwhile `touch notes.txt` succeeds and creates an empty file in `~/my-app`.

**Cause.** Your approval and the sandbox are separate steps. Permissions come first: Claude Code consults your permission rules and permission mode to decide whether the command runs at all. The sandbox then limits the running command, and by default the operating system allows or blocks each file write. A blocked write ends in an error even though the command was approved.

By default, only the folder you launched Claude Code from and a temporary folder created by Claude Code are writable. Your home folder is neither, so the write was blocked.

**What can happen next.** After a failure like this, Claude can ask to run the command outside the sandbox.

- In the Manual permission mode, you get a prompt. In a terminal, look for the word **unsandboxed** in its title.
- In auto mode or `bypassPermissions` mode, or when a matching allow rule exists, the request can be approved with no prompt. In auto mode the sandbox still blocks the first attempt, but Claude can rerun the command outside the sandbox without asking you, so the file can end up in your home folder anyway.

**Fix.** Have Claude write inside the starting folder, allow the additional folder that your work needs, or approve the unsandboxed run if you want that file created.